**No account team: how do we ask for EFS approval?**

*Small company here, and nobody at Anthropic is assigned to us. We need our user profile approved for the whole application under Enterprise Frontier Safeguards on Claude Platform. Are we stuck?*

No. If you don't have an Anthropic account team, contact the Anthropic sales team at https://claude.com/contact-sales. Organizations that do have an account team ask that team instead. The same contact handles both situations: requesting Enterprise Frontier Safeguards (EFS) approval for a whole-application user profile in the first place, such as an `application` profile that you created yourself, and following up on an approval that you're waiting for.